Before writing any code, Jamal, a freelance developer, has to pick a Zoom toolkit for two clients. One wants captions produced from calls that are already on its Zoom calendar. The other wants its own video rooms inside a coaching app it runs.

The meeting-bots guide in the partner-built Zoom plugin for Claude gives a direct rule. Choose the Meeting SDK for joining existing Zoom meetings and for transcription bots. Choose the Video SDK for custom video sessions you control and for BYOS recording. The reason lies in what each one joins: the Meeting SDK joins Zoom meetings, while the Video SDK joins Video SDK sessions. Jamal's captioning client needs a bot in existing meetings, so that job goes to the Meeting SDK. The coaching app's self-run rooms go to the Video SDK.